Permission to ask AWS STS for an identity token is granted to the role behind the workload. If an EC2 instance, ECS task, or Lambda function will exchange such tokens for Claude API access through Workload Identity Federation, its IAM role receives a one-statement policy that covers all resources:

```json
{"Version": "2012-10-17", "Statement": [{"Effect": "Allow", "Action": ["sts:GetWebIdentityToken"], "Resource": "*"}]}
```

The single action allowed there is `sts:GetWebIdentityToken`.